Claude Cowork can build a founder's interview contact list, according to Anthropic's Founder's Playbook. It starts from the target profile the founder defined with Claude, which includes job titles, company types and seniority levels. Using that profile, the guide says, Claude Cowork researches and compiles a structured list of prospects enriched with LinkedIn profiles and verified contact information. It then drafts personalized outreach emails at scale, tailoring each one to the individual's role and context.